**Troubleshooting: "This promotion is not available for your account" in Claude**

*Symptom.* You try to apply a coupon or promotion to a paid Claude plan, and the message "This promotion is not available for your account" appears.

*What the message means.* Your account is ineligible for the offer because of its subscription history. Coupons and promotions for Claude are generally open only to people who are trying a paid plan for the first time, and the message reports that your account doesn't meet that condition.

*Check 1: Are you subscribed right now?* If you currently pay for a Claude plan, you are an active paid subscriber. That status alone makes you ineligible, and it is one of the two reasons behind this error.

*Check 2: Have you ever subscribed?* The second reason is a past subscription. Your account can have no active plan today and still receive the message, because having been a paid subscriber at some earlier point also rules you out.

*Reading the result.* A yes to either check explains the error. The two causes are alternatives, so only one has to apply. In both cases the account has already had a paid Claude plan, which means it isn't a first-time trial of the kind that coupons and promotions are generally offered for.